**Are `required` and `auto_install` two names for the same thing?**

*Both sound like "it gets installed for you". I'm new to Claude Enterprise plugins and picked one at random. Did it matter?*

It did. Both are values of `installation_preference`, the setting that controls who can use an organization-owned plugin, and both put the plugin in place for members. They differ on removal: members cannot remove a `required` plugin, and they can remove an `auto_install` one.

The other two values install nothing up front. With `available`, a member can install the plugin on request, and `not_available` hides it. If you chose wrong, the Plugins API lets you change the setting with `POST /v1/organizations/plugins/{plugin_id}/installation_settings/{target}`, for the whole organization or for one group, using an Enterprise Admin API key with the `write:plugins` scope.